A developer at a logistics firm exposes a route-planning job as a Model Context Protocol (MCP) tool. The job is expensive, and his workaround is to keep the request open and hope nothing gives up before the answer is ready.

The MCP Tasks Extension, defined in SEP-2663 (created 2026-04-27, now Final), addresses this case. It allows a server to answer a `tools/call` request with an asynchronous task handle in place of the final result. The handle refers to the work in progress, and the client polls to fetch the outcome later. His server can hand back the handle, and the calling application retrieves the planned routes once they exist. The client must have declared the extension in its capabilities for the server to respond this way. SEP-2663 records the design as accepted; the current MCP specification and changelog hold the authoritative requirements.